You subscribed in Google Cloud Marketplace yesterday, closed the browser, and want to continue setup today. Pick your project in the Google Cloud console's Claude page and then choose the **Anthropic managed** option. That brings you back to Claude Models on Google Cloud (Anthropic managed), the Anthropic-run Claude API tied to your project. The Claude page is at https://console.cloud.google.com/agent-platform/claude-platform.